**ID prefixes in a Managed Agents deployment object**

The `depl_` prefix marks the deployment ID in the Claude API's example of a Claude Managed Agents (beta) deployment. In that same object, the agent ID begins with `agent_`, the environment ID with `env_` and the vault IDs with `vlt_`. The `agent` field is an object with an ID, a type and a version.

```json
{
  "id": "depl_011CZkZcDH3vPqd7xnEfwTai",
  "agent": {
    "id": "agent_011CZkYpogX7uDKUyvBTophP",
    "type": "agent",
    "version": 1
  },
  "environment_id": "env_011CZkZ9X2dpNyB7HsEFoRfW",
  "vault_ids": ["vlt_011CZkZDLs7fYzm1hXNPeRjv"]
}
```